**Q: We're piloting the Claude add-ins for Word and Excel. Our gateway users land on a screen asking them to "Enter model name", while the Bedrock group gets a "No Claude model" error. Are these two different problems?**

They report the same failure: the Claude for M365 add-in could not find Claude models when it connected. What you see depends on the connection path. When requests route through an LLM gateway such as LiteLLM, Portkey, or Kong, sign-in usually stops at the "Enter model name" screen. On the paths that call the cloud provider directly (Bedrock direct, Vertex AI direct, and Foundry direct), the connection error usually starts with "No Claude model" or "Model unavailable". The underlying cause differs by path, so check each group's connection separately.